`report-pack`, a skill in Anthropic's Small Business plugin, has Claude render its briefing as one HTML artifact in the house style defined at `../../shared/artifact-style.md`. The artifact adds to the chat summary and workbook and never replaces them. Headline metrics appear as stat tiles with their comparisons as context lines, and grouped report rows form a table with tabular-nums. The `business-pulse` context sits in its own panel below, where watch-list items carry warn or critical status pills. Down sources are named in one quiet footer line.